**Signed out of Claude everywhere after a migration**

Being logged out of Claude on every device is expected once a move to an Enterprise workspace completes or a personal account closes under a domain claim. To get back in, enter your work email at claude.ai, which sends you on to your employer's login page. Trouble at that point can mean the company's identity provider doesn't include you yet, and your IT admin is the person to ask. This login method is the organization's single sign-on (SSO).